After a month of trial and error, a small architecture firm's Claude setup in Slack is cluttered with test routines and half-configured channels. The office manager wants a clean start without reinstalling the app.

Disconnecting the workspace from Claude Tag fits this. It is done at `claude.ai/admin-settings/claude-tag`. Anthropic deletes the workspace's sessions and transcripts, memory, routines and artifacts, scopes (a scope is a place, such as a channel or workspace, with its own settings page), and members' account links. The app stays installed, so a workspace admin can pair again. Uninstalling would delete the same data plus the app's installation credential.

One exception applies on Slack Enterprise Grid: members' account links stay while another workspace in that Grid, or the Grid itself, is still connected to the Claude organization.